# Code review: a shell function that reads a memory on Amazon Bedrock

A teammate submitted this bash function for the beta Retrieve a Memory endpoint of the Claude API on Amazon Bedrock. It is meant to return one memory, a text document, from a memory store.

```bash
get_memory() {
  curl https://bedrock.$AWS_REGION.amazonaws.com/anthropic/v1/memory_stores/$MEMORY_STORE_ID/memories/$MEMORY_PATH \
      -H 'anthropic-version: 2026-10-21' \
      -H 'anthropic-beta: managed-agents-2026-04-01'
}
```

**Comment 1: the last URL segment is wrong.** The route is `GET /anthropic/v1/memory_stores/{memory_store_id}/memories/{memory_id}`. Its two string path parameters are the ID of the store holding the memory (`memstore_...`) and the ID of the memory itself (`mem_...`). The function gets the first one right but passes the memory's path where the memory ID belongs.

**Comment 2: keep the ID in your records.** Retrieve, update and delete all take the memory's ID. That ID survives a change of path, so a saved `mem_...` value continues to point at the same document, whereas a saved path can go out of date.

**Comment 3: the request carries no credentials.** Sign it with AWS SigV4. That means adding `--aws-sigv4` with the region and the `bedrock` service name, `--user` with the key pair, and an `x-amz-security-token` header with the session token.

**Revised version:**

```bash
get_memory() {
  curl https://bedrock.$AWS_REGION.amazonaws.com/anthropic/v1/memory_stores/$MEMORY_STORE_ID/memories/$MEMORY_ID \
      -H 'anthropic-version: 2026-10-21' \
      -H 'anthropic-beta: managed-agents-2026-04-01' \
      --aws-sigv4 "aws:amz:$AWS_REGION:bedrock" \
      --user "$AWS_ACCESS_KEY_ID:$AWS_SECRET_ACCESS_KEY" \
      -H "x-amz-security-token: $AWS_SESSION_TOKEN"
}
```

Callers now set `MEMORY_ID` instead of `MEMORY_PATH`, along with the four `AWS_` variables.